**Decision guide: is this data pack ready to deliver?**

Use these questions to review a data pack, the Excel workbook of financial data built with the datapack-builder skill from the investment-banking plugin in Anthropic's financial-services GitHub repository. Each comes from the skill's final delivery checklist. A "no" means that the item needs fixing before delivery.

**Is the workbook organized?** Every required tab should be there, in logical sequence, with a clear header and title. If the executive summary runs past one page, shorten it.

**Do the numbers hold up?** Confirm that all figures trace to documents, URLs or data servers. Replace any hardcoded calculated value with a formula, and verify subtotals and totals. If assets do not equal liabilities plus equity, the balance sheet fails. A #REF!, #VALUE! or #DIV/0! error also fails.

**Do values display correctly?**

| Kind of value | Required display |
|---|---|
| Year | 2020, 2021, 2022, without commas |
| Financial data | $50.0, with a $ sign |
| Operational metric | 100 stores or 250 employees, with no $ sign |
| Percentage | 15.0% |
| Negative amount | $(15.0), not -$15.0 |

**Does the layout meet the professional standards?** Headers belong on the left in bold, and numbers belong on the right. Sub-items are indented 2 spaces. A subtotal has a single underline above it, while a final total has a double underline below it. Panes are frozen on the headers and the font stays consistent throughout. If a border serves no structural purpose, remove it, since borders are kept to a minimum.